The skill `email-brand-template-system` ships in the Email Template Design – Automations.app plugin, which is listed in the Claude marketplace. According to that listing, the skill builds a reusable brand email design system. The system is made up of color and typography tokens, rules for text and images, and documented template variants.